`us-east-1` is the region Anthropic suggests for one resource on Claude Platform on AWS, and both that region and the cloud account should be settled ahead of setup. An AWS organization that uses resource control policies (RCPs) to block outside accounts has an extra task, best raised early: getting Anthropic's AWS account excepted. The resource behind these preparations is the Amazon S3 bucket for the Enterprise Frontier Safeguards beta.